An agent that registers hundreds of strict tools with deeply detailed schemas gives the Claude API a lot to compile, and more complex schemas take longer. Claude structured outputs guard against this with a cap of 256 `strict: true` tools per request, which is the only explicit limit. Beyond it, internal limits bound how big compiled schemas may grow, and compilation times out at 180 seconds as a final limit. Together these form the schema complexity limits, though some rules and limits are different on Claude 5.5 and earlier models.